With Google Cloud credentials, a session resource's token is rotated by sending `Authorization: Bearer $(gcloud auth application-default print-access-token)`, `anthropic-version: 2026-10-21` and `anthropic-beta: managed-agents-2026-04-01` to the address below, whose path carries the project and the workspace ID. Rotation is at present restricted to `github_repository` resources.

```
https://claude.googleapis.com/v1/projects/$ANTHROPIC_GOOGLE_CLOUD_PROJECT/locations/global/workspaces/$ANTHROPIC_GOOGLE_CLOUD_WORKSPACE_ID/invoke/v1/sessions/$SESSION_ID/resources/$RESOURCE_ID
```

This is the Google Cloud (Anthropic managed) form of Update Session Resource, an endpoint in Claude's Managed Agents beta.